**First steps of a custom prompt evaluation workflow for Claude**

A custom prompt evaluation workflow tests how well a prompt written for Claude does its job. The Claude Academy course "Claude with Amazon Bedrock" begins such a workflow with two steps. The first is to define a clear goal, meaning a statement of what the prompt should produce. The second is to generate test data, meaning example inputs to feed into that prompt. In the course's example, the goal is AWS-specific code with no extra explanation, and the test data is a list of AWS coding tasks.